# Decision guide: which Foundry client and call style in the Anthropic Python SDK?

Python code that uses the Anthropic SDK with Foundry does not use the `Anthropic` class. It uses `AnthropicFoundry`, or its asynchronous counterpart `AsyncAnthropicFoundry`. Two questions settle which class and which method to write.

**Is the program synchronous or asynchronous?** Ordinary blocking code takes `AnthropicFoundry`. Code built on `asyncio` takes `AsyncAnthropicFoundry`, imported from `anthropic` and created with `api_key` and `resource`.

**Should the text arrive all at once or piece by piece?** `client.messages.create` returns a message object. `client.messages.stream` opens a stream whose `text_stream` attribute yields pieces of text to iterate over.

| Need | Client class | Request | Reading the text |
|---|---|---|---|
| Synchronous, one message | `AnthropicFoundry` | `client.messages.create(...)` | loop over `message.content` |
| Synchronous, streamed | `AnthropicFoundry` | `with client.messages.stream(...) as stream:` | `for text in stream.text_stream:` |
| Asynchronous, one message | `AsyncAnthropicFoundry` | `await client.messages.create(...)` | loop over `message.content` |
| Asynchronous, streamed | `AsyncAnthropicFoundry` | `async with client.messages.stream(...) as stream:` | `async for text in stream.text_stream:` |

All four styles can take the same request arguments, for example:

```python
model="claude-sonnet-5-6",
max_tokens=1024,
messages=[{"role": "user", "content": "Hello!"}],
```

In both streamed styles, the loop body `print(text, end="", flush=True)` writes each piece to the terminal without adding line breaks between pieces.

The two asynchronous styles belong inside a coroutine such as `async def main()`, which the script starts with `asyncio.run(main())`. A short command-line script that prints a reply as it is produced fits the second row, and an `asyncio` application with the same goal fits the fourth.